Every reply in a pharmacy inventory bot passes through one helper that returns a string. When Claude Opus 5.5 asks to see the desktop, the developer base64-encodes the capture and drops the long string in as ordinary text.

That is the wrong shape for the computer use tool's `screenshot` member in `computer_toolset_20260801`. This member is answered with an image block rather than text, so the `content` of the `tool_result` is a list. In Python, where `png_base64` holds the encoded capture:

```python
result["content"] = [
    {
        "type": "image",
        "source": {
            "type": "base64",
            "media_type": "image/png",
            "data": png_base64,
        },
    }
]
```

The helper therefore has to pass along either a string or a list of content blocks. The picture must also already fit the model's image size limits, because the Claude API doesn't downscale it and rejects an oversized `tool_result` image with a validation error.